Finding declined approvals in Claude for M365 OpenTelemetry data takes two checks. When a user turns down a card raised while a `deferred` tool such as `execute_office_js` is running, the span normally reports failure, with `user_rejected` in `tool.error_type` and `false` in `tool.success`. A refused change to saved instructions or to a setting like web search looks different, because its `agent.tool_execution` span reports success. To learn what happened there, read `tool.output` on calls to the `auto_accept` tools `update_setting` and `update_instructions`.